A backend developer named Ngozi thinks through bugs while walking her dog and likes to put her half-formed ideas to Claude before they fade. She wants a button on her iPhone to bring up the app so that she can stop searching for an icon with a leash in her other hand.

The Action button can be set to open Claude for iOS on iOS 18 and above. Ngozi configures it like this:

1. Open the Settings app.
2. Go into the "Action Button" settings.
3. Swipe until "Controls" appears.
4. Click "Choose a Control..."
5. Scroll to "Open Claude."
6. Click back into Settings.

The option she needs sits under "Controls," so the swipe in step 3 matters. With the setup complete, she holds the Action button to access Claude for iOS.